Letting npm scripts run freely, pausing before a git push and refusing reads of env files and secrets are three kinds of Claude Code permission rule, all committed in `.claude/settings.json`:

```json
{
  "permissions": {
    "deny": ["Read(./.env)", "Read(./.env.*)", "Read(./secrets/**)"],
    "ask": ["Bash(git push *)"],
    "allow": ["Bash(npm run *)"]
  }
}
```

Matching is literal, which leaves gaps. Running `grep -r` from the directory that holds a denied file can still read it, as can some other Bash commands. A push written as `git -C . push` isn't caught by the ask rule. The allow rule also needs each person to trust the folder first.